The Amazon Bedrock version of Claude Managed Agents was released as a beta on December 1, 2026. AWS held three roles in it. It operated the service, it billed customers for their usage, and its IAM system controlled who had access. A team adopting it therefore managed permissions through AWS IAM and saw the charges come from AWS.